# Troubleshooting: Claude Code ignores my CLAUDE.md

**Symptom.** You wrote an instruction in CLAUDE.md, the markdown file that gives Claude persistent instructions in Claude Code, and Claude doesn't act on it.

**Check 1: Did the file load?** Run `/context all` and read the **Memory files** list. Every CLAUDE.md and CLAUDE.local.md that should load at launch belongs there, and Claude can't see one that is absent. Confirm too that the file sits in a location that gets loaded for your session.

**Check 2: Is it in a subdirectory?** A `CLAUDE.md` below your working directory loads on demand, so its absence from **Memory files** is normal. Watch the terminal for a `Loaded` line with its path. To test a new file, create it from your shell instead of having Claude write it, then ask Claude to read a file in that subdirectory.

**Check 3: Did you set `CLAUDE_CONFIG_DIR`?** With that variable set, instruction files in `~/.claude` can stop loading in v2.1.347 or later. Keep your existing file in play by adding this import line to `$CLAUDE_CONFIG_DIR/CLAUDE.md`:

```markdown
@~/.claude/CLAUDE.md
```

**Check 4: Is the wording concrete?** A file that loaded can still be too vague. "Use 2-space indentation" gets better results than "format code nicely."

**Check 5: Do two files disagree?** When separate CLAUDE.md files give different guidance for one behavior, Claude may choose between them arbitrarily. Compare the loaded files and remove the contradiction.